**The optional separate test app**

A separate test app is a second OAuth app that a developer registers in the Claude Console for testing Linked billing, the beta feature that lets customers pay for a product's Claude usage through their own Claude organization. It is independent of the production app: its connections, test users, status and operator service account (the non-human account that bills linked customers) are all its own. Registering one is a choice. Any new app starts in testing, so the production app and its test users are already enough to try linking.